`/cancel-ralph` is the command in the Ralph Loop plugin for Claude Code that cancels an active Ralph loop, the cycle in which Claude is fed the same prompt repeatedly. Its usage is the bare command:

```
/cancel-ralph
```

According to the plugin's help command, it checks for the active loop state file, removes `.claude/.ralph-loop.local.md`, and reports the cancellation along with the iteration count.